**Troubleshooting: setup went through, yet EFS deliveries to S3 fail**

When a bucket was accepted by AWS for Enterprise Frontier Safeguards (EFS) on Amazon Bedrock and deliveries still don't succeed, look at two places in its configuration. Read the bucket policy for a rule refusing any upload that lacks an encryption header. Then see whether the bucket has a default retention under Object Lock. Either one alone makes deliveries fail without stopping AWS from accepting the bucket, so both the encryption-header deny policy and the Object Lock default retention should be absent.